A contractor building a help desk for a utility company is reviewing a teammate's token code for shared browsing sessions. He wants a checklist of what each token must carry, so that nothing is missing or filled from the wrong place.

The get-started guide in the Zoom plugin for Claude lists six required fields in the payload of a Zoom Cobrowse SDK JSON Web Token (JWT):

- `app_key`: the Zoom SDK Key, not the API Key
- `role_type`: the user role, `1` for customer and `2` for agent
- `iat`: the token issue timestamp, in epoch form
- `exp`: the token expiration timestamp, in epoch form
- `user_id`: a uniquely identifiable user ID
- `user_name`: the user's name, at most 80 characters

Two checks deserve attention in review. Setup provides both an SDK Key and an API Key, and `app_key` takes the SDK Key. Any name longer than 80 characters exceeds the `user_name` limit.